**Importing `AnthropicBedrock` and calling `client.messages.create`**

`AnthropicBedrock` comes from `anthropic` in Python and from `@anthropic-ai/bedrock-sdk` in TypeScript (`import AnthropicBedrock from "@anthropic-ai/bedrock-sdk"`). Its `aws_region` or `awsRegion` option picks the AWS region for the Amazon Bedrock request, and `client.messages.create` generates text in either language.

```python
from anthropic import AnthropicBedrock

client = AnthropicBedrock(aws_region="us-west-2")

message = client.messages.create(
    model="global.anthropic.claude-opus-4-6-v1",
    max_tokens=256,
    messages=[{"role": "user", "content": "Hello, world"}],
)
print(message.content)
```

Claude Opus 4.6 doesn't support the latest SDK's default API version, `2026-10-21`, on Bedrock and can return a 400 error. Install with `pip install -U "anthropic[bedrock]<2"` for this model.